**Not waiting for the daily renewal in a Kubernetes cluster**

A daily CronJob normally renews the server certificate that the setup component issues for a Claude Enterprise MCP tunnel installed with Helm. When it hasn't, trigger a run yourself in the cluster, rerunning setup beforehand if its last attempt failed. Certificates that you issue are renewed separately. Replace `mcp-tunnel` if your install uses another name.

```bash
kubectl -n mcp-tunnel create job renew-now --from=cronjob/mcp-tunnel-cert-renew
kubectl -n mcp-tunnel wait --for=condition=complete job/renew-now --timeout=120s
kubectl -n mcp-tunnel logs job/renew-now
kubectl -n mcp-tunnel delete job renew-now
```

The manual Job is built from `mcp-tunnel-cert-renew`.